A library's patron-help widget needs a plain string to display, but the Anthropic Python SDK hands back a response whose `content` is a list. The developer has been grabbing the first item and hoping it holds words.

Claude API responses are made of content blocks, each with a `type` such as `text` or `tool_use` (a request to run a tool). Selecting by type avoids relying on position. Anthropic's customer support chatbot example looks for the first `text` block in `response_message`, the result of `messages.create`:

```python
text_block = next(
    (block for block in response_message.content if block.type == "text"), None
)
if text_block is None:
    raise Exception("An error occurred: Unexpected response type")
response_text = text_block.text
```

The `None` default covers a response with no such block, and the chatbot raises its "Unexpected response type" exception in that case. It applies the same search to the follow-up response after a tool result.